A weather-alert startup built its prototype directly on the Claude API, where Claude returns each alert as JSON in a fixed shape. The rest of its stack lives on AWS, and the lead developer wants to know whether that behavior is offered there as well, and whether it counts as a finished feature.

The behavior comes from structured outputs, which make Claude's response follow a JSON schema sent with the request. The feature has stable status on the Claude API, and it has the same status on three AWS routes:

- Claude Platform on AWS
- Amazon Bedrock
- Amazon Bedrock (bedrock-runtime)

Whichever of these routes the startup picks, structured outputs are stable there. The supported-model list for the feature includes `claude-opus-5-6`, `claude-sonnet-5-6` and `claude-haiku-5-5`.